**Where `enableWeakerNestedSandbox` and `enableWeakerNetworkIsolation` go**

`sandbox.enableWeakerNestedSandbox` and `sandbox.enableWeakerNetworkIsolation` are Claude Code keys placed directly inside the `sandbox` object. Each is accepted in any settings file (user, project, local, or managed), with limits on project and local settings. The first lets the sandbox run in an unprivileged Docker container on Linux and WSL2, and the second lets sandboxed commands on macOS reach the system TLS trust service. Both reduce security.

```json
{
  "sandbox": {
    "enabled": true,
    "enableWeakerNestedSandbox": true
  }
}
```